Reading a long reference leaves a campground reservation site's developer restless, and he retains more by poking at something and watching the result. He has to get comfortable writing prompts for Claude before building a feature that answers campers' packing questions.

For interactive learners, Anthropic offers two prompt engineering tutorials that can serve as the starting point instead. The first is on GitHub at https://github.com/anthropics/prompt-eng-interactive-tutorial, and it teaches prompt engineering fundamentals with plenty of examples. The second is a lighter-weight version of the tutorial, presented as an interactive Google Sheets spreadsheet at https://docs.google.com/spreadsheets/d/19jzLgRruG9kjUQNKtCg1ZjdD6l6weA6qRXG5zLIAhC8. If he wants the fuller treatment he can take the GitHub route, and if he wants something lighter he can open the spreadsheet. One caution applies: the GitHub tutorial was written for Claude 3 models, so "Prompting best practices" is the one to follow where the two differ.